**One reply format for prompts, tool calls and files**

An AI security server, the HTTPS service that rules on Inference hooks requests for a Claude Enterprise organization (no other kind has the feature), writes the same JSON verdict whichever kind of frame it is answering. The effect depends on the frame. In one case a denial stops every tool call, ends the response with the denied-prompt error plus the `deny_reason`, and leaves in place the text sent before the first call, while an allow lets the calls run and the response continue. That case is the tool call frame.